A university IT developer wrote a script that mirrors department rosters into the school's claude.ai organization, creating groups and assigning custom roles each term. The group and role requests carry a special header that a former colleague added, and nobody remembers whether it still matters.

The script calls the Admin API user-management endpoints for Claude Enterprise (claude.ai) organizations, which cover members, invites, groups, and custom roles. These endpoints left beta on August 19, 2026. The header in question is this one:

```
anthropic-beta: ce-user-management-2026-07-13
```

Group and custom-role requests no longer require it. Requests that still send it are accepted unchanged, so the roster script runs as it is, and the developer can delete the line whenever convenient. Any new sync code for groups or custom roles can leave the header out from the start.